# Code review: a `managedMcpServers` entry for the local Microsoft 365 connector

An administrator submitted this entry for Claude Desktop on 3P. It configures the local Microsoft 365 connector, the built-in server that runs on each user's device and calls Microsoft Graph directly. The tenant is a commercial one.

```json
{
  "name": "Microsoft 365",
  "server": "microsoft365",
  "transport": "...",
  "clientId": "APPLICATION_CLIENT_ID",
  "scopes": ["User.Read", "Mail.Read", "Calendars.Read", "offline_access"]
}
```

**Comment 1: remove `transport`.** Claude Desktop rejects any entry that combines `server` with `url`, `transport`, or `command`.

**Comment 2: add `tenantId`.** Four fields are required: `name` (a unique display name that users see in connector settings), `server` (always `microsoft365`), `clientId` (the Application (client) ID of the app registered for local mode), and `tenantId` (the Directory (tenant) ID).

**Comment 3: replace the `scopes` array.** An entry with that array is rejected as well. The correct field is `scope`, singular, and it holds one space-separated string of delegated Graph scopes that the connector requests in place of the default read set.

**Comment 4: `azureCloud` can stay out.** Its default, `global`, suits this tenant and would also be right for a Microsoft 365 GCC tenant. Only GCC High (`us-gov-high`) and DoD (`us-gov-dod`) need another value.

**Comment 5: the other omissions are fine.** Three more fields are optional. `continuousAccessEvaluation` is `enabled` unless set to `disabled`, and it governs Graph token lifetime and revocation speed on Claude Desktop 1.49585.0 or later. `sensitivityLabels` names Microsoft Purview labels to block, and `toolPolicy` sets per-tool approval locks as it does for any managed server.

The corrected entry:

```json
{
  "name": "Microsoft 365",
  "server": "microsoft365",
  "tenantId": "DIRECTORY_TENANT_ID",
  "clientId": "APPLICATION_CLIENT_ID",
  "scope": "User.Read Mail.Read Calendars.Read offline_access"
}
```